Amazon Bedrock (`bedrock-mantle`) is operated by AWS, and it is handled separately where Claude prompt caching limits are concerned. Its minimum prompt lengths, its failure behavior and its usage field names are described in the Bedrock prompt caching documentation. The per-model minimums that Anthropic lists apply wherever a model is available on four other platforms: the Claude API, Claude Platform on AWS, Claude Models on Google Cloud (Google managed) and Claude in Microsoft Foundry.